**Q: What conformance pass rate does an MCP SDK need for Tier 1 vs Tier 2?**

Tier 1 calls for a 100% pass rate on the conformance tests, and Tier 2 calls for 80%. Those tiers come from SEP-1730, the Model Context Protocol's SDK Tiering proposal, and the figures are as described in SEP-2484 (created 2026-03-27). Because the percentages are measured against the conformance suite, they mean only as much as the suite covers. SEP-2484 addresses that by requiring in-scope Standards Track proposals to merge a conformance scenario before going `Final`. SEP-2484 is kept as a historical record and does not reflect changes made after it was finalized.